About 90 minutes of small daily wins make up most of the time that Anthropic sales leader Travis Bryant reports saving. One win is room booking: external meetings on his Google Calendar with no conference room get one each morning through a skill launched by a scheduled task. Another is call prep: ahead of every meeting, a separate skill combines BigQuery spend with Salesforce pipeline status in a brief that is waiting when he opens his laptop. Both skills run in Claude Cowork.